A travel startup runs trip-research agents on Claude Managed Agents. Finance asks for a ceiling on what each customer's research run can cost, and a developer responds by shortening the allowed reply length. Runs with many turns still get expensive.

The developer reached for the wrong control, because the Claude Platform has two that do different jobs. `max_tokens` caps the length of one response. A session budget caps what one Claude Managed Agents session can spend, as a dollar limit on its list cost. For a per-customer ceiling, the startup should put a session budget on each research session, with the amount given in cents, so "500" means $5. `max_tokens` should be set where response length applies, with enough room for the work. Behind both, a workspace spend limit serves as the final backstop.